`raw_body`, the raw request body in the Zoom webhook signature formula, must match the original bytes of the request. The Zoom plugin's webhooks runbook, in Anthropic's knowledge-work-plugins repository, states that verification fails if it differs, for example after pretty-printing or re-stringifying. The runbook therefore warns: "Do not re-serialize parsed JSON for signature material."

```text
payload = "v0:" + x-zm-request-timestamp + ":" + raw_body
```